**Q: I'd like to skip the guided setup and run the CopilotKit finance assistant (the Claude Managed Agents quickstart) myself. Which commands, in what order?**

Three commands start it. The second uses the `ant` CLI and is needed one time, to create the environment and the agent:

```sh
npm install
ant apply agents environments
npm run dev
```

`npm run dev` starts two dev servers, with the runtime on port 8787 and the web app on port 5173, so you open http://localhost:5173.

The remaining scripts cover builds and checks. `npm run build` builds the frontend to `web/dist`, `npm start` runs the production server with the API and the built frontend on one port, and `npm run typecheck` typechecks both workspaces.